Every night, Diego's scheduled job runs Claude Code with nobody at the keyboard. One of the connected tool servers sometimes stops to ask a question, no one replies, and the call times out. Diego wonders what Claude is told at that point.

Claude Code 2.1.310 changed the error for this case. It applies when three conditions hold: the session is non-interactive, an MCP tool call times out, and the server's elicitation (its request for an answer) is still unanswered. The error now tells Claude two things: that no answer came, and not to repeat the call.

For Diego's nightly job, the timeout error that Claude receives therefore identifies the missing answer and carries an instruction against calling again. The changelog describes this wording for non-interactive sessions with an unanswered elicitation.